**Claude says it made a plot. Where is it?**

I asked Claude to chart my data using the code execution tool on the Anthropic API, and its reply describes the visualization, but I don't have an image file. How do I get it?

Files that Claude generates, such as plots or reports, are stored in the execution container, and you download them with the Files API. Search the response for blocks with `type: "bash_code_execution_output"`, since those contain the file IDs of generated content. Then download by ID. In the Python examples of the Claude Academy course Building with the Claude API, a helper function does it:

```python
download_file("file_id_from_response")
```

Replace the placeholder string with the ID found in that block.